**Keeping request options when you spin off a new thread**

Whether a new message thread inherits the original's request options depends on how you make it. This concerns the SDK helper for Claude API message threads, a beta feature. In Python, TypeScript, C#, Go, Java and PHP, a thread started from the old helper's params gets fields and conversation only, and you supply the request options yourself at creation. Ruby developers can skip that step, as Ruby's params already hold them. The method that copies request options in every SDK is `thread.fork()` (`thread.Fork()` in C# and Go, `$thread->fork()` in PHP, `thread.fork` in Ruby).